**Distributing plugins that sync can't fetch**

Two routes exist for a Claude Team or Enterprise owner whose plugins sit in private locations that marketplace sync can't reach. One is uploading each plugin by hand in Organization settings > Plugins & skills: click "Add," then "Upload a plugin," and select "Add to an existing marketplace." The other is relocating the folders into the marketplace repository, giving each `marketplace.json` entry a relative source path like `"./plugins/my-plugin"`, pushing, and syncing again. Both address skipped plugins and the error "External plugin source type is not supported. Supported types: git-subdir, github, url."